Turning a root cause analysis into a finished pull request meant, for Sentry, running a coding agent. Running one in turn meant building sandboxing, lifecycle management and an agent runtime, a significant detour for a team whose focus was debugging with its Seer agent. Instead of spending months on that construction, Sentry got all three, including a secure runtime, from Claude Managed Agents.